Marketers who want to manage and analyze ad-tracking campaigns directly from Claude can do so for campaigns held in Voluum, the performance-marketing tracking and analytics platform. The connection comes through the Voluum plugin, which the Claude marketplace lists at claude.com/marketplace/plugins/voluum. That page describes the plugin as a way to connect Claude to Voluum so that campaign management and analysis happen in Claude itself.